**Remembering things between conversations**

*My assistant should recall a user's project notes the next time they open a chat. Does the Claude API have a tool for this, and where would the notes live?*

Look at the memory tool. It lets Claude save information and retrieve it in later conversations, and the storage is files that you control. Memory is an Anthropic-schema client tool, meaning Anthropic publishes the tool's schema and trains Claude on it while your application carries out every call. So when Claude asks to store or retrieve a note, your code handles that operation and returns the outcome in a `tool_result` block. Anthropic's infrastructure doesn't execute these calls for you.